An alert that a moving company copies onto all of its S3 buckets fires whenever a half-finished upload is more than a day old. It now fires on the bucket holding safety data from the company's Claude quoting assistant, and the on-call engineer wants sensible thresholds.

That bucket is customer-owned storage for Enterprise Frontier Safeguards (EFS, in beta), and the setup file from the Claude Console gave it lifecycle rules that tidy up on their own schedule. Incomplete multipart uploads are stopped after 7 days, so a two-day-old one isn't overdue. Old versions under the `slab/` and `media/` prefixes are deleted after 3 days. Inventory reports expire after 14 days. One more rule removes leftover delete markers. The engineer can line her alerts up with those periods: 3 days for old versions, 7 for uploads, 14 for reports.